Months ago, a publishing company on Claude Enterprise stopped employees from asking for a certain connector in claude.ai. The editorial team now has a good case for it, and Priya, the administrator, wonders whether she should wait for the restriction to lapse. It will not lapse: this is a Connector Request Block, which prevents members from asking for one directory connector and does not expire. Three actions remove it. Priya can call the Delete Connector Request Block endpoint, the connector's Connector Request can be approved, or an owner can enable the connector in claude.ai. Afterwards she can check the result with `GET /v1/organizations/connector_request_blocks`, sending `anthropic-beta: ce-connectors-2026-09-16`. The Connectors API is in beta, serves Claude Enterprise organizations only, and excludes organizations with HIPAA readiness enabled.